Dispatchers for an electric delivery-van fleet ask a Claude API assistant for the battery level of six vans. The checks are independent, yet Claude works through them one at a time and the answer arrives slowly. In the app's stored history, every lookup's answer was appended as a separate user turn.

That layout is the likely culprit. When Claude calls tools sequentially although parallel calls would be better, look first at message history formatting. Parallel tool use calls for the answers to travel together: gather the `tool_result` blocks and send them all in a single user message instead of one per turn. For the fleet app, six battery checks mean six `tool_result` blocks in one message. Keep one result for every `tool_use` block, and place those results before any text in the message.